**Q: Steps to get Apple to refund a Claude for iOS subscription?**

Use Apple's problem-reporting site:

1. Sign in at reportaproblem.apple.com with the Apple Account that bought the subscription.
2. Tap or click "I'd like to," then choose "Request a refund."
3. Pick your reason and click "Next."
4. Select your Claude subscription and click "Submit."

Apple reviews the request and notifies you of its decision, and you can return to reportaproblem.apple.com at any time to see the status. Asking for a refund does not cancel the subscription. You also need to cancel it, or future charges will continue.